`search(query, k=20)` is the retrieval method of `ContextualVectorDB`, the Python vector store in the Claude Cookbook contextual retrieval guide (September 13, 2024). It embeds the query with Voyage AI's `voyage-2`, unless the same query is already in `query_cache`, in which case the stored embedding is reused. Chunks are scored by dot product, and the best `k` come back with their metadata and similarity. An empty database raises `ValueError`.

```python
if not self.embeddings:
    raise ValueError("No data loaded in the vector database.")
similarities = np.dot(self.embeddings, query_embedding)
top_indices = np.argsort(similarities)[::-1][:k]
```